**Dropping old tool output while remembering the call**

An agent that calls many tools ends up with a context window crowded by their results, such as bulky document reads. When those older results are re-fetchable, they can be removed from the window, and the agent still retains the record that it made each call. That behavior is tool-result clearing, a context engineering strategy that developers using Anthropic's API find within the first-party context editing feature.